Priya leads platform engineering at a logistics company. Her team already runs a proxy product in front of its model provider, and forty developers now want Claude Code to go through it without each person setting things up by hand.

What she needs is an organization-wide rollout of an LLM gateway for Claude Code. The gateway is the deployed product that receives Claude Code's requests and forwards them to the provider. The rollout is an administrator's job with four parts: configure the gateway to forward what Claude Code sends, issue credentials to developers, distribute the configuration through managed settings, and verify that the rollout works.

The rollout starts from a gateway that is already deployed and meets Claude Code's gateway requirements. For deploying or operating the gateway product itself, Priya follows that product's vendor documentation.